# Worked example: a client meeting and the Meeting Prep Agent

Suppose a firm has deployed the Meeting Prep Agent, a Claude Managed Agent template from Anthropic's GitHub repository anthropics/financial-services. An advisor at the firm has a client meeting coming up, and the client has sent an email and supplied a document beforehand.

**What starts the run.** In the typical setup, the firm's workflow engine kicks off the agent from the calendar event for the meeting. A team that wants to see what steering events (the instructions that direct the deployed agent) look like can consult `steering-examples.json`, which ships with the template.

**Who handles the client's material.** The email and the document both count as untrusted under the template's rules. Of the template's three tiers, `news-reader` is the one that touches such content. Its tool set is limited to `Read` and `Grep`, and it has no connectors, so the tier exposed to the client's material holds neither `Write` nor `Edit` nor a link to the CRM.

**Who builds the deck.** That job goes to `pack-writer`, which the template calls the Write-holder. It is equipped with `Read`, `Write` and `Edit`, and like `news-reader` it has no connectors. The client's email and document are never opened directly by `pack-writer`. The file that it produces follows this pattern:

```
./out/briefing-<client>.pptx
```

**Who receives it.** The advisor is the audience for the finished pack. In a note marked "Not guaranteed", the template's README says that "this pack is for the advisor, not the client" and that there is no client-facing send.